**Purpose and origin of the k12-teacher-skills evaluation rubrics**

The GitHub repository anthropics/k12-teacher-skills holds the source code and evaluation framework for the agent skills included with Claude for Teachers. Its `evals` directory contains rubrics for benchmarking the quality of K-12 classroom materials, both those that the repository's skills generate and similar artifacts. Learning Commons and Anthropic developed the rubrics jointly, as part of what they call a shared commitment to transparent, field-grounded quality standards for AI in K-12 education.

The two organizations state a goal for the materials being judged. AI-generated instructional materials should be explainable and able to be tied to authoritative sources. In the words of the evals README, "every output traces back to validated academic standards, learning science research, and high-quality instructional materials, not an approximation of them."

A rubric in this collection is made of criteria, and each criterion stands for one specific aspect of a classroom artifact produced by a large language model (LLM). The criteria are designed for LLM-as-judge prompts, in which a language model scores the materials against the rubric. That is not their only use, since human evaluators can apply the same criteria and developers can adapt them for deterministic scoring.

Learning Commons and Anthropic publish the rubrics openly so that other developers, researchers and AI-in-education practitioners can inspect the standards, reuse them and help improve them. They describe the set as a living framework. By their account the criteria are grounded in extensive literature review and expert input, and they intend to revise them as the field learns more and receives feedback.